**Q: We've run server-side fallback on ordinary requests for a while and are moving to message threads. Does anything behave differently?**

Two things change with the Claude API's server-side fallback beta. First, on a message thread the API might skip a fallback model, so don't assume that each model in `fallbacks` gets an attempt after a refusal.

Second, sticky routing is off. Sticky routing is the behavior in which, once a fallback model has answered, later requests for that conversation that set `fallbacks` go directly to it without running the requested model. A request that continues a message thread neither starts sticky routing nor uses it. An earlier fallback answer therefore won't cause thread-continuing requests to be routed straight to the fallback model.